Starting coverage on a new company and then valuing it is a two-stage job that Claude can handle with two Skills. For the first stage, an analyst uses the Skill that produces a research report with an investment recommendation, called initiating coverage research. For the valuation stage, the analyst moves to the Skill that projects cash flows and runs scenario analysis, called Discounted Cash Flow (DCF) modeling. The pairing is an example of combining Claude for Financial Services Skills, which are in research preview and limited to waitlisted Claude for Financial Services users who have been granted access.